A parenthetical stops a developer who is choosing Claude API features for a wedding-venue quoting tool. One rating reads "Yes" with an extra word after it, and he wonders whether it means customer messages get saved somewhere.

Anthropic's feature eligibility tables use three values: "Yes", "Yes (qualified)", and "No". The middle value means that prompts and Claude's outputs are not stored, while a bounded technical artifact is retained briefly so the feature can function. To learn what that artifact is, he reads the Details column of the same row, which names it.

Anthropic's general retention commitments govern these features. Retained data is never used for model training without express permission, only what is technically necessary is kept, and it is purged on the shortest practical time to live (TTL). Where a specific TTL applies, the feature's own page documents the duration.